To execute agent work on the company's build servers, a developer at a firmware shop plans to start the ready-made background process that ships with his Go SDK and point it at the Google Cloud setup.

That process is a pre-built self-hosted sandbox worker for Claude Managed Agents, and it won't serve this case. The workers in the `ant` CLI and in the Python, TypeScript, and Go SDKs don't support Claude Models on Google Cloud (Anthropic managed), the Anthropic-run Claude API reached through a Google Cloud project. Switching among those languages or to the CLI doesn't help.

Self-hosted sandboxes (beta) themselves are available on this offering. He implements his own worker, which calls the Environments Work endpoints directly. The worker authenticates with Google Cloud credentials, because API keys aren't supported, and it needs the IAM roles and permissions required for environments.